**Is there a Claude plugin that gets my notes into Word without me reformatting everything by hand?**

Yes. Markdown to Word, a plugin in the Claude marketplace at claude.com/marketplace/plugins/markdown-to-word, turns Markdown text into a Word document. You paste in the text you want converted, and you get back a .docx file, which is Word's document format. The listing gives three examples of what you might paste: notes, a README, or an answer from the chat. If Claude has just written a reply that you want to keep as a document, that answer can go in the same way as text you wrote yourself. The plugin is made by Pagespool.